**Transcript text size setting**

Transcript text size was a Claude Desktop setting until v6.6395.0 (2026-11-17) removed it. The removal was listed among the release's General changes. From that release on, transcripts read at one size. A person who wants them larger should use zoom, since the setting is no longer there to adjust.